More than 2,500 papers were the basis for curating a set of 150 tools, 59 databases and 106 software packages for biomedical research. An AI agent built on Claude connects to all of them through a feature that Anthropic's case study calls unified environment access. The feature is part of the generalist agent architecture of Biomni, created by researchers at Stanford.